**So with the initiating-coverage skill I should show a range of values and not a single number?**

That's right. The valuation-methodologies reference of the initiating-coverage skill (equity-research plugin, Anthropic's anthropics/financial-services repository) says to always present a valuation range rather than a point estimate. The range is built from three scenarios. The base case is the most likely one, the bull case uses optimistic assumptions for revenue growth and margins, and the bear case uses conservative assumptions. Its illustrative example:

```
Bear Case: $38 - $40
Base Case: $42 - $46
Bull Case: $48 - $52
```

The repository states that its agents draft analyst work product for review by a qualified professional and do not make investment recommendations.